Two teammates at a tide-forecast app describe what sounds like the same error about a note blocking a security sign-off, though one reads the interface in a different language.

The Security posture page in claude.ai has two similar refusals about an attestation's comment. Displayed wording and language can differ, so the team should check the meaning and the timing together:

- "This control's attestation has a comment that this page no longer shows for your organization" appears only once **Attest** has been clicked in the dialog box. The attestation shows nothing earlier.
- "This attestation may have a comment that couldn't be loaded." is visible on the attestation itself and inside the dialog box, where **Attest** cannot be clicked.

Asking each teammate "Were you able to click **Attest**?" helps sort them out. The page can refuse saves for other causes too, with different messages.